`max_tokens: 0` in a Claude Messages API request pre-warms the prompt cache, meaning it fills the cache before real traffic arrives. The API reads the prompt into the model, writes the cache at any `cache_control` breakpoint, and returns immediately without generating output. The response carries an empty `content` array, `stop_reason: "max_tokens"`, and a fully populated `usage` block.